Guests at a ski resort message a Claude agent from two places: a lobby screen written in C# and a mobile backend written in Go. In both, the code that wraps a guest's words also states that the wrapped thing is text, and that line names something the upgraded SDKs have removed.

For Claude API version `2026-10-21`, a beta Managed Agents text block is built without `Type`. The field is required and has one possible value, so it became a constant. In C# SDK v13, drop `Type = BetaManagedAgentsTextBlockType.Text`:

```csharp
new BetaManagedAgentsTextBlock { Text = "Hello Claude!" };
```

In Go SDK v2, drop `Type: anthropic.BetaManagedAgentsTextBlockTypeText`:

```go
anthropic.BetaManagedAgentsTextBlockParam{
	Text: "Hello Claude!",
}
```

Go marshals the omitted field as its one value when it turns the struct into JSON, so the block is still labeled in the request.